**Still working, or stuck?**

Every hour, Annika reloads a page to see whether the cloud account for her funeral-home paperwork assistant has finished connecting. The access check passed, yet the label never says that everything is complete, and she can't tell patience from neglect.

Once a cloud account is linked in Claude Platform's Verification Portal, Anthropic shares the organization's existing user profiles with it. Two statuses on the **Linked accounts** page describe that step, and under both the account is already linked.

- **In progress:** the sharing is still running. Waiting is the only action.
- **Taking longer than expected:** the sharing has stalled. If this status stays, contact the account team or Anthropic support.

Annika only needs to read which of the two she has.